**Glossary: four terms behind `ant` credentials**

These entries cover authentication in `ant`, the command-line tool for the Claude API.

**Workspace scope.** A token from interactive `ant auth login` belongs to one organization and to no more than one workspace. The API shows that token only the resources in its workspace. When an agent, session or file seems to have gone missing, the likeliest explanation is that it was created under one workspace and is being looked up under another.

**Rebinding.** Getting a token for a different target. Editing a profile's config is not rebinding:

```sh
ant profile set workspace_id wrkspc_01... --profile analytics
ant auth login --profile analytics
```

The first line changes the stored setting and leaves existing credentials bound where they were. The second line mints a token for the new workspace.

**Hard expiry.** A fixed end of life for the refresh token held in a login profile. It does not slide forward with use, so a profile exercised every day still reaches it. If a profile that worked before starts failing authentication, log in again with `ant auth login` before investigating anything else. On the Ruby gem, check that SDK's own guidance first.

**Federation profile.** A profile used with Workload Identity Federation, the method for non-interactive workloads such as CI, servers and containers. It matters when a federation rule needs a workspace ID. With no profile in play, `ant` leaves `ANTHROPIC_WORKSPACE_ID` out of the exchange, so exporting that variable alone has no effect on it. Store `workspace_id` in the federation profile and set `ANTHROPIC_PROFILE` to that profile's name.